**My agent works for hours and occasionally makes a mess. How can it save its progress and have something to fall back on?**

Git can serve as a checkpoint-and-recovery mechanism in long-running agent workflows, and the Claude bash tool handles Git operations like any other shell command. A typical commit sequence:

```bash
git status && git add . && git commit -m "message"
```

For a plain backup of a directory, an archive command works:

```bash
tar -czf backup.tar.gz ./data
```

Claude requests these commands and your application executes them in its persistent bash session, so files they create, such as `backup.tar.gz`, are still there for later commands. Run that session in an isolated environment as the least-privileged user able to do the work, and log every command with its output.